**Reading only part of a file (Python Agent SDK)**

Sometimes a range of lines is all that Claude needs from a long file. In the Claude Agent SDK for Python, a starting line number and a line count select that range, and they are passed to the `Read` tool as `offset` and `limit`. Either one may be omitted. The file itself is identified by `file_path`, given as an absolute path. This input asks for 50 lines beginning at line 200:

```python
{
    "file_path": "/home/dev/app/server.py",
    "offset": 200,
    "limit": 50,
}
```